**When QuickBooks Payroll disagrees with itself**

A `total_count` of 50 from `qbo_payroll_get_employees` cannot be true alongside `has_employees: false` and `run_payroll_ready: false` from `qbo_payroll_get_company_payroll_readiness` on the same company. Such a clash is a defect in the tool, unlike lists that are merely empty, which show a gap in data. The response is to trust the employee list for the roster, hold off staging as long as readiness is negative, put both figures on record for the owner in one line, and deliver a run sheet for entry into QuickBooks Payroll. Anthropic's payroll-prep skill (small-business plugin) sets this procedure.